To draw a meter of how the agent's context is being used, Rafael wrote a regular expression that pulls numbers out of a markdown table. He would rather read structured data.

When you send `/context` as a prompt through the TypeScript Agent SDK, Claude Code returns an assistant message whose `message.content` holds the markdown table. On Agent SDK v0.3.232 or later, that same message also has `context_usage`, a structured copy of the report typed as `SDKContextUsage`.

```typescript
import { query } from "@anthropic-ai/claude-agent-sdk";

for await (const message of query({ prompt: "/context" })) {
  if (message.type === "assistant") {
    console.log(message.context_usage ?? message.message.content);
  }
}
```

Claude Code doesn't set the field on any other assistant message, and earlier versions deliver the table without it. Rafael should read the field when it's present and fall back to the markdown text when it isn't.